**Q: Something in my agent's memory changed overnight and I don't know what did it. Is there any kind of change log, or should I have built one?**

One already exists. Each mutation to a memory in a Claude Managed Agents memory store (beta) produces a memory version, an immutable record whose ID has the form `memver_...`. The version endpoints serve three purposes: auditing who changed what and when, inspecting or restoring an earlier snapshot, and scrubbing sensitive content from history with the redact operation. To see one memory's history, newest first, with the Python SDK:

```python
versions = client.beta.memory_stores.memory_versions.list(
    store.id,
    memory_id=mem.id,
)
for version in versions:
    print(f"{version.id}: {version.operation}")
```

Writes an agent makes to a store attached with `read_write` access create versions attributed to that session.